Every autumn a university admissions office has about 800 transcripts to summarize. Its developer assumed she would first have to register a separate agent for each kind of helper.

Dynamic workflows in Claude Managed Agents (beta, header `managed-agents-2026-04-01`) make that step optional. With workflows on, the session's agent writes a workflow and decides whether to start a run. Each thread in the run, meaning a context-isolated event stream with its own history, runs one of two things: an agent listed in `workflows.predefined_agents`, or an agent the workflow itself defines. When no list exists, the workflow defines every agent it runs.

She also has no threads to create, because the server creates session threads for the run as the workflow needs them. She still adds a system-prompt line saying when to start a run, since no API call starts one.